A final report with readiness gates applied comes fifth in a six-step preflight sequence, followed only by stopping and cleanup. Four steps lead up to it. First `Prober` / `Reporter` are initialized, then media permissions are requested and devices enumerated. Targeted diagnostics run third, and a comprehensive network diagnostic runs fourth while its stats stream to the UI. The Zoom plugin's probe-sdk skill, in Anthropic's knowledge-work-plugins repository, gives this as the common lifecycle pattern for the Zoom Probe SDK.